**How a late retry unlinks a customer**

A retry loop that resends a used refresh token a minute after a successful refresh costs you the customer's link. All of their tokens are revoked, their status becomes **Unlinked**, and billing them is impossible until they go through linking again. The cutoff is 30 seconds from the moment `auth.claude.com` replaced the token. Past that point, Linked billing in the Claude Platform OAuth beta answers the resend with `invalid_grant` and terminates the connection between the customer's Claude organization and your user profile.